Kofi teaches an evening C++ course and is preparing a small video-call exercise for Windows. His draft includes the SDK headers, and he wants students to write type names such as `IZoomVideoSDK` without a qualifier in front of each one.

The Zoom Video SDK for Windows has its own namespace, and the API reference in the partner-built Zoom plugin for Claude (anthropics/knowledge-work-plugins) shows two ways to bring it in. One is an ordinary C++ using-directive, and the other is a macro:

```cpp
// Namespace
using namespace ZOOM_VIDEO_SDK_NAMESPACE;
// Or use macro
USING_ZOOM_VIDEO_SDK_NAMESPACE
```

The two are alternatives, so a file uses one or the other. In the reference, the line comes after the `#include` lines. The directive `using namespace ZOOM_VIDEO_SDK_NAMESPACE;` ends with a semicolon, and the macro `USING_ZOOM_VIDEO_SDK_NAMESPACE` is shown without one. Kofi chooses the directive because his students already know that syntax.